Enterprise admins were promised an email before their organizations' default changed, while new sessions in most Claude apps on Pro, Max, and Team plans were due to switch the week after October 22, 2026, the date of Anthropic's update. The switch meant that an automated check, not the user, would review each action, letting safe ones proceed and blocking risky ones as Claude looked for a different route. Anthropic's name for this new default is auto mode.